**Q: Could an MCP server reuse an agent's token against our self-hosted Claude Managed Agents API? A teammate raised this in review and I wasn't sure.**

It could in one setup: when the authorization server that accepts the deployment's workload authorization grants also issues the deployment's single sign-on tokens. If an agent's access token carries one of the audiences that the deployment accepts for sign-on, the MCP server receiving that token could call the deployment's API. To prevent it, get the `audiences` from the deployment's `auth.issuers` entry and keep those values out of every token you issue to agents. An agent's token should have an audience that only the MCP server named in `resource` accepts.